**Q: I use Cowork and have no way to set environment variables. How do I give Claude for Manufacturing our labor and burden rates?**

Use the plugin's second route, the plant's rates file. It exists for anyone who cannot set an environment variable, and the plugin counts every Cowork user in that group.

The file is a `## Plant rates` block written by step 10 of `onboarding`, the setup skill, after your plant has seen the values and said yes. It is kept on the private `Plant rates: <company>` page in your Claude account. The plant profile's `### Commercial rates` section then records only the state of each rate. The field layout is fixed by the onboarding skill's `reference/config-profile.md`.